An infrastructure engineer at a fishing gear retailer is used to configuring everything about Claude in Anthropic's own dashboard. Her company reaches Claude through a vendor's catalog-tagging product, and she has been told the company must hold its own storage bucket and key. She opens the dashboard to register them.

For requests sent through a vendor's product, that is the wrong destination. A company turning on Enterprise Frontier Safeguards (EFS), which is in beta, doesn't add cloud resources in the Claude Console for these requests. It asks the vendor how to set up its bucket and key. The company holds both, and the vendor helps with the setup, connects them and turns on EFS in its product. Her next move, once the terms are accepted in Anthropic's Verification Portal, is a message to the vendor asking for its bucket and key instructions.